When a web page is meant to be the starting point for an agent, Claude Managed Agents onboarding can use it in place of the interview. The interview, which normally begins with the user describing the task, is then replaced by that page. To take this path, the user writes the page's address directly after the onboarding subcommand:

```
/claude-api managed-agents-onboard https://...
```